**I've been handed a "ticket routing with Claude" project and have no ML background. What sort of problem is this, and is there help with the first prompt?**

It's a classification problem. You define the categories ahead of time, and Claude reads each ticket's content and assigns it to one. Categories can reflect the type of issue, how urgent it is, the expertise needed to resolve it, or other factors relevant to your team.

For the prompt itself, try the metaprompt recipe in the Claude Cookbook, which has Claude write a first draft for you:

https://colab.research.google.com/github/anthropics/claude-cookbooks/blob/main/misc/metaprompt.ipynb

As a point of comparison, Anthropic's example routing prompt contains the ticket text and asks for two things: a one-sentence summary of the request and its intent label.